# Troubleshooting tools in the Claude Messages API

These checks apply to the `tools` array of `POST /v1/messages`.

**A result doesn't line up with its call.** The model's call is a `tool_use` block carrying an `id`, such as `toolu_01D7FLrfh4GYq7yT1ULFeyMV`. Your `tool_result` block belongs in a later `user` message and repeats that value:

```json
{
  "type": "tool_result",
  "tool_use_id": "toolu_01D7FLrfh4GYq7yT1ULFeyMV",
  "content": "259.75 USD"
}
```

**You're unsure whether a custom tool name is valid.** Test it against `^[a-zA-Z0-9_-]{1,128}$`. Only letters, digits, underscores and hyphens qualify, and the length is 1 to 128 characters. The field can't be omitted, because the model calls the tool by it.

**A defined tool isn't available at the start.** Look for `defer_loading: true`. That setting leaves the tool out of the initial system prompt, and it loads only when tool search returns it through a `tool_reference`.

**A custom tool's input doesn't stream, although the fine-grained-tool-streaming beta is active.** Check `eager_input_streaming`. A value of `false` disables streaming for that tool despite the beta. Null, the default, follows the beta headers. With `true`, parameters stream incrementally as they are generated, and types are inferred on the fly without buffering the full JSON.

**Python variables don't carry over between code execution requests.** Carrying interpreter state forward is called REPL state persistence. Version `code_execution_20260120` added it to `code_execution_20250825`, and `code_execution_20260521` has it too. Confirm the tool version, then two further conditions: the feature applies with programmatic tool calling, and the requests must reuse the container.